**What is the `elst_` ID that EFS onboarding asks for, and where does it come from?**

It identifies Anthropic's eligibility list. When a platform onboards an end customer (one of the customers it serves Claude to) into Enterprise Frontier Safeguards (EFS), a beta feature, on Claude Models on Google Cloud (Google managed), the first job is to check eligibility. Download the eligibility list from Anthropic and match the end customer against it. Hold on to the list's ID, the value beginning with `elst_`, because you pass it as `eligibility_list_id` when you create that customer's user profile and mark it as eligible. If you can't find the customer on the list, ask your Anthropic account team about them.